**Thinking display setting in the Anthropic Python SDK**

The thinking display setting became generally available (GA) in the Anthropic Python SDK with version 0.85.0, released on 2026-03-16. The feature was named thinking-display-setting in that release. A further display mode called `updates` was added later, as a beta, in version 1.1.0 on 2026-08-26. The general availability step for the setting itself belongs to 0.85.0.